**Reading a 400 that names your environment as self-hosted**

A 400 response saying "Environment env_... is a self-hosted environment. `resources` are not supported with self-hosted environments." is what Claude Managed Agents (beta) returns when a `file` or `github_repository` resource is attached to a session on such an environment. Deployments aimed at one follow the same rule. Remove those attachments and have your orchestrator fetch the content before dispatch. The single resource type that self-hosted environments accept is `memory_store`, and even that is unavailable on Claude Platform on AWS and Claude Models on Google Cloud (Anthropic managed).